**My agent rewrites its system prompt and edits old turns between requests. It runs fine on Claude Fable 5.1, so I assume moving to Claude Fable 5.2 is just a model ID change?**

Don't assume that. The handling of the prefix check is one of the changes from Claude Fable 5.1 that can break code on Claude Fable 5.2 (`claude-fable-5-2`) and Claude Mythos 5.2 (`claude-mythos-5-2`). On those two models, if `prefix_mismatch_behavior` is unset and a request fails the prefix check, the API returns a 400 error, and this applies to every account.

Before switching, audit whether your code changes `system`, `tools`, or earlier messages. Your agent changes two of the three, so review that logic and see whether your requests set `prefix_mismatch_behavior`.